**Changed top-level TTL to `1h`, now getting 400s**

*Worked fine yesterday. A helper in our code stamps `{"type": "ephemeral"}` on the final block of every Claude request, if that matters.*

It does matter, because the two TTLs (cache lifetimes) now disagree. When the last block already carries an explicit `cache_control` with the same TTL as the top-level field, automatic caching is a no-op, which is why the request passed before. When the last block's TTL differs, the API returns a 400 error.

Your helper's marker uses the 5-minute default, while the top level now asks for one hour:

```json
{ "cache_control": { "type": "ephemeral", "ttl": "1h" } }
```

Give both the same TTL, or remove the marker from the last block and let automatic caching place the breakpoint.